The internal host app, Scenario 2 in the iOS Meeting SDK scenarios of the partner-built Zoom plugin (Anthropic's knowledge-work-plugins repository), is an app that starts meetings on the host's side. It uses the host start flow with `ZAK`. Moderator tools are enabled only after host privilege has been confirmed, and the app applies policy checks in two areas: recording and participant management.